`context.log` records messages from the example action handlers of the email-agent demo (`anthropics/claude-agent-sdk-demos`), the TypeScript functions that execute one-click chat actions. Called as `context.log(message)`, it logs progress. The handlers wrap their work in try/catch, and on failure they call it with `"error"` as a second argument. They do not rethrow; they return an `ActionResult` with `success: false` and a message containing `error.message`.

```typescript
} catch (error) {
  context.log(`Failed to summarize CEO updates: ${error}`, "error");
  return {
    success: false,
    message: `Failed to generate summary: ${error.message}`
  };
}
```